# Checklist: Mapping In-Session Controls to Zoom Video SDK Helpers

An application's control panel usually needs buttons for people, messages, media and sharing. This checklist matches each to the helper named in the Windows guide of the Zoom plugin's Video SDK skill (`anthropics/knowledge-work-plugins`). All of these helpers are fetched from the root `IZoomVideoSDK` object.

1. **Participants.** `IZoomVideoSDKUserHelper` covers `removeUser(user)`, `makeHost(user)`, `makeManager(user)` and `changeName(user, name)`.

2. **Chat.** `IZoomVideoSDKChatHelper` sends to everyone with `sendChatToAll(message)` and to one person with `sendChatToUser(user, message)`.

3. **Commands.** `IZoomVideoSDKCmdChannel` has a similar pair: `sendCommand(user, cmd)` and `sendCommandToAll(cmd)`.

4. **Audio.** Muting belongs to `IZoomVideoSDKAudioHelper`, through `muteAudio(user)` and `unmuteAudio(user)`. The same helper holds `startAudio()`, `stopAudio()`, `getMicList()`, `getSpeakerList()`, `selectMic()` and `selectSpeaker()`.

5. **Camera.** `IZoomVideoSDKVideoHelper` supplies `startVideo()`, `stopVideo()` and `startVideoCanvasPreview(hwnd, aspect, resolution)`. For a camera picker, `getCameraList()` returns `IZoomVideoSDKCameraDevice` entries with `getDeviceName()`, `getDeviceId()` and `isSelectedDevice()`, and `switchCamera(deviceId)` changes the camera.

6. **Share controls.** `IZoomVideoSDKShareHelper`, from `getShareHelper()`, starts a share with `startShareScreen(monitorId)`, `startShareView(hwnd)`, `startShareComputerAudio()` or `startSharingExternalSource(source)`, and ends it with `stopShare()`.

7. **Share state and rules.** The share helper answers `isSharingOut()`, `isOtherSharing()` and `isShareLocked()`, and it sets `lockShare(lock)` and `enableMultiShare(enable)`.

8. **Whiteboard.** This one is a step deeper. The share helper's `getWhiteboardHelper()` returns an `IZoomVideoSDKWhiteboardHelper*`.